**Pull request description: add a Go client for Claude Models on Google Cloud (Anthropic managed)**

*What this does.* The summarizer worker gains a client for Claude Models on Google Cloud (Anthropic managed), the Anthropic-operated Claude API accessed through our Google Cloud project. The Go SDK's client for this platform is in beta.

```go
import "github.com/anthropics/anthropic-sdk-go/v2/googlecloud"

client, err := googlecloud.NewClient(ctx, googlecloud.ClientConfig{})
if err != nil {
	return err
}
```

`NewClient` accepts a context plus a `googlecloud.ClientConfig` and hands back a pair: a `*googlecloud.Client` and an error, which is checked before the client is used.

*Module path.* I ran `go get github.com/anthropics/anthropic-sdk-go/v2` and moved every SDK import in the project to `/v2`. The alternative was to remain on the bare path, `github.com/anthropics/anthropic-sdk-go`, at v1.83.0 or later, and import `github.com/anthropics/anthropic-sdk-go/googlecloud`. Either works, but a blend of the two across imports fails to compile, which explains why the diff touches so many files.

*Call sites.* After construction, the client is called the way the standard Anthropic client is. In Python terms, that means `client.messages.create(...)` or `client.beta.sessions.*`, exactly as on `Anthropic()`. The platform has per-feature limits, so please flag any feature we rely on that hasn't been checked for availability. Our `ant` CLI scripts construct no client, so this change has no counterpart there.

*How to confirm the platform.* Reviewers can look for three marks of the Anthropic-managed offering:
- The package is `googlecloud` (other SDKs have `GoogleCloud` in the client name).
- Outbound requests go to `claude.googleapis.com`.
- Access is granted through `roles/claude.admin`, `roles/claude.user` or `roles/claude.viewer`.